**A cutoff the agent cannot see coming**

A localization tool runs a Claude API agent that updates translated strings across a mobile app's repository. To limit spend, the developer's loop counts tokens and kills the run at a threshold, leaving half-edited files and no cheaper successes.

Task budgets fit this goal. Claude sees the budget and paces itself against it, which is why this is the budget control that saves money.

A task budget is advisory: it steers the model and does not stop it, so the developer should verify on the localization workload that runs actually adhere to it. The feature is in beta and is not available on every current model, so availability, along with the parameter shape and the streaming requirement, needs checking before any wiring. A tighter budget also trades away some pass rate, which makes the eval the place to choose the number.